Tomás, a solo marketer for a yoga studio, has just read a long review of how his site performs in search and wonders how to turn it into actual work.

Anthropic's marketing plugin (anthropics/knowledge-work-plugins) builds that step into its `/seo-audit` skill. After presenting the audit, Claude is told to ask:

"Would you like me to:
- Draft content briefs for the top keyword opportunities?
- Create optimized title tags and meta descriptions for your key pages?
- Build a content calendar based on the gap analysis?
- Dive deeper into any specific section of the audit?
- Run this same analysis for a different competitor or domain?"

Each option continues from the audit he already has. Tomás might pick the title tags and meta descriptions, which are also among the skill's examples of quick wins, or ask for the calendar to plan his posts.